**400 with `storage_verification_failed` on a GCS attach, right after a key edit. Retry or repair?**

*Enterprise Frontier Safeguards (beta), Claude Admin API, customer-owned Google Cloud Storage bucket.*

Repair first. Look in `error.details.failed_checks` for an `encryption` check. Together with `error.details.error_code` set to `storage_verification_failed`, it is what the attach request returns when the bucket's default key differs from the key it had at activation. To fix it:

1. Apply the setup again from the same folder with the same values, which sets the key back.
2. Check that the plan destroys nothing.
3. Send the attach request again.

Keep the other key enabled, because objects written under it stay encrypted with it. If you can't set the key back, contact your Anthropic account team.